Explanatory Output Style is a plugin in the Claude marketplace. Its job is to add educational insights to Claude's responses, covering the implementation choices made in the code and the patterns found in the codebase. The plugin is a recreation of an earlier feature, the "Explanatory" output style, which has been deprecated. The marketplace listing describes it as mimicking that deprecated style, so the same kind of explanatory commentary remains available in plugin form.